A café owner who uses Claude has come across content that he believes is illegal and wants Anthropic to remove it. While searching for help, he notices that Anthropic's email address for authorities and regulators accepts submissions to remove content, and he starts drafting a message to it. That is the wrong channel for him. The address handles removal submissions only when they are governmental, because it is reserved for government authorities and regulators. A user's request for content removal goes through Anthropic's separate Illegal Content Reporting mechanisms. The Claude Help Center article "Point of Contact for Authorities and Regulators" points users to those mechanisms under its "Illegal Content Reporting" heading, so he follows that pointer and makes his request there.